With the agreement accepted this morning, a developer at a water-meter manufacturer wants a visible sign that access arrived before assigning follow-up work. One teammate has already begun drafting a request for new cloud storage for their field-notes assistant on Claude Platform.

The sign is in the Claude Console. When the **Programs** page at platform.claude.com/settings/programs shows **Configure**, the company has access under the Enterprise Frontier Safeguards (EFS) terms. The next task depends on what it uses. For EFS, which is in beta, the team goes on to add cloud resources, following the EFS setup guide. If the manufacturer uses only Enterprise Data Controls, which the same terms cover, it doesn't need its own storage bucket and the request can be dropped. If **Configure** is absent, the setup guide lists cases to check at the end of its part on accepting the terms.